`model_fallback: false`, placed under `inference` in the settings file of a self-hosted Claude Managed Agents server, is the fix for one gateway problem. A model gateway that you name in `ANTHROPIC_BASE_URL` might reject the server-side fallback field or header in the server's model calls. Use the setting when every turn fails for that reason.

```yaml
inference:
  model_fallback: false
```